Ngozi built a tmux status widget for her Linux workstation. It scrapes the text of her terminal to show which mode Claude Code is in. One morning the widget goes blank, although Claude Code itself works normally.

Her widget searches for the arrows that Claude Code shows beside the mode in its footer. Claude Code 2.1.359, released January 5, 2027, changed those footer mode arrows from ⏵⏵ to ►► on Windows and Linux. The two pairs look alike but are different characters, so her text match failed.

Tools that read the screen should accept both forms, so she widens the pattern in place of swapping one pair for the other:

```
grep -E '⏵⏵|►►'
```

A colleague who drives Claude Code from a screen-reading test script on Windows makes the same edit, because the change covered his platform too.